**When Claude Code skips a newer Opus on a Claude apps gateway**

Claude Code can pass over a newer Opus that appears below an older one in the administrator's model list. Placing the newest version at the top prevents that:

```yaml
models:
  - id: claude-opus-5-6
    upstream_model:
      bedrock: us.anthropic.claude-opus-5-6
  - id: claude-opus-4-8
    upstream_model:
      bedrock: us.anthropic.claude-opus-4-8
```

That list is the `models` block of the Claude apps gateway's `gateway.yaml`. Gateway developers get the newest Opus named there by built-in ID, for Opus 4.7 onward, and the same holds for Sonnet from Sonnet 4.6. If they still land on another model, a policy, a default model, or an upstream provider's own `models` list may be responsible.